**Q: Am I right that when I first issue a hold with the litigation-legal `/legal-hold` skill, it sets a refresh date about half a year out?**

Yes. In the Litigation Counsel plugin from anthropics/claude-for-legal, `--issue` sets `next_refresh` with a default of six months out. That is the last of several steps the skill gives Claude for first issuance: capture the scope, the custodians (the people likely to hold relevant material), the date range and the systems; draft `legal-hold-v1.docx`; update the `legal_hold` fields in the matter log; and append a history entry. The skill treats this mode as required when `legal_hold.issued == false` and the matter is active or reasonably anticipated.